**Colleagues ping our lawyers all day with questions. I heard Claude's intake tool just forwards everything to Legal. True?**

Not quite. The legal artifact in Claude for legal teams that gives every Legal question "one front door" answers some questions itself. A legal artifact is a ready-made, editable template, and you set this one up by adding your approved guidance and a record of who covers what. Colleagues ask in plain words. Routine questions get an answer straight away, and everything else goes to the right lawyer. Those routed requests carry a status you can track, with four values: on time, at risk, late, or waiting on the requester.